`ZoomVideoSDKSubscribeFailReason_TooFrequentCall` is value 6 of the `ZoomVideoSDKSubscribeFailReason` enum, the set of failure reasons reported by the `onVideoCanvasSubscribeFail` callback in the Zoom Video SDK for Windows. The Windows API reference of the partner-built Zoom plugin (anthropics/knowledge-work-plugins) gives a specific remedy for it: add `Sleep(200)` between subscribe calls.

```cpp
Sleep(200);
```